Mei-Ling leads a small web team with four chores nobody wants: an old module still on a retired API, a design doc half built, a sprawling utilities file, and a pile of labeled issues. Each is long, and each has a clear finish line.

That shape suits `/goal` in Claude Code, which keeps Claude working turn after turn until a model confirms a completion condition. It is meant for substantial work with a verifiable end state, and each chore has one:

* Migrate the module until every call site compiles and tests pass.
* Implement the design doc until all acceptance criteria hold.
* Split the large file into focused modules until each is under a size budget.
* Work through the labeled backlog until the queue is empty.

A session holds one active goal, so she starts with the migration:

```text
/goal every call site uses the new API, compiles, and tests pass
```